**Q: My computed signature never matches on MCP webhook deliveries. I parse the JSON, stringify it again and HMAC it with the `whsec_...` string. What's wrong?**

Both the body and the key are wrong. The MCP Events extension (SEP-3415, created 2026-10-05, Final) defines the signature as:

```
HMAC-SHA256(secret, webhook-id + "." + webhook-timestamp + "." + body)
```

The result is encoded as base64 with a `v1,` prefix. `body` is the raw HTTP request bytes exactly as received, and receivers MUST compute the HMAC over those bytes, never over a re-serialized JSON object. `secret` is the base64-decoded bytes of the value after `whsec_`, and not the whole string. The `webhook-id + "." + webhook-timestamp + "."` portion is UTF-8. Capture the body before any parsing, and decode the secret before using it as the key.